# Five misconceptions about rerunning MCP tunnel setup on Helm and Argo CD

These corrections concern Claude Enterprise MCP tunnels installed under the default name `mcp-tunnel`. For research preview tunnels they apply on release 3.0.0 or later. "CA" means certificate authority.

**"Any Helm failure calls for an uninstall."** Only a failed first install does. Check with:

```bash
helm history mcp-tunnel -n mcp-tunnel
```

If the output holds nothing except a failed revision 1, run `helm uninstall mcp-tunnel -n mcp-tunnel` and install the chart again.

**"A failed upgrade needs a different command."** It needs the same one. Leave the release installed and repeat that `helm upgrade`.

**"Deleting the `mcp-tunnel` Secret gives setup a clean start."** The Secret can contain a CA that is already on the tunnel, and setup keeps it. Preserve the Secret on both Helm and Argo CD, just as Docker Compose users preserve `data/`. The uninstall command above doesn't remove it.

**"Applying a change is all it takes, whatever the CA."** When neither the first install nor an upgrade failed, you leave the release installed and apply the change. An install with its own CA needs one more argument to run setup, placed after the values file:

```text
-f values.yaml --set setup.force=true
```

**"Argo CD reruns setup the way Helm does."** Argo CD has a procedure of its own. Set `setup.skip: false`, then start a full sync. A sync that already failed is started as the documented fix for a sync failing at setup explains. If the install uses its own CA, return `setup.skip` to `true` afterward.